"What to look for across responses" is the closing box in the teacher guide of the `k12-check-for-understanding` skill, from Anthropic's `anthropics/k12-teacher-skills` repository. It holds 2–3 asset-based sentences grounded in the coherence map. The box addresses whether a shared pattern in students' answers points to one prior-grade gap that those students can all be routed to, or whether there are scattered on-grade confusions that each need different handling. In the HTML it is the `<div class="look-for">` block.